**Q: I finished my first Claude Code plugin and it works on my laptop. How do other people get it?**

A plugin you build locally exists only on your machine until you distribute it. A Claude Code plugin is a directory of components, such as skills, agents, hooks, and MCP servers, named by a `plugin.json` manifest. There are three ways to get it to others:

1. **Send it directly** to a few people, as the directory or a `.zip` of it.
2. **List it in your own marketplace**, which teammates add once and then install the plugin from by name.
3. **Submit it to Anthropic's directory**, where it has to pass review before people can add it.

The first route needs no publishing, the second delivers your updates to teammates, and the third makes the plugin available on claude.ai and in Cowork.